**My Go switch on `ReasonCode` panics in `default`. A reviewer objects. Who's right?**

*I handle `high_risk` and `indeterminate` from Claude Managed Agents tool-use events, and I treat anything else as impossible.*

Your reviewer. Clients for Claude Managed Agents (beta) should tolerate a `reason_code` they don't recognize. The field is spelled `ReasonCode` in Go and C#, and `reasonCode` in Java and PHP. The same rule covers the `type` inside a tool-use event's `evaluation` object, which names the policy behind the outcome (`always_allow`, `always_ask` or `auto`): an unfamiliar value there shouldn't crash your code either.

Have the `default` branch record the value and continue. The event's top-level `evaluated_permission` still gives the outcome, `"allow"`, `"ask"` or `"deny"`. Reason codes are for branching and audit records, not for display to end users.